# Code Review: Tool Handler for a Claude API Client with `batch_tool`

This Python handler (Anthropic SDK, `claude-sonnet-5-5`) serves a request offering `get_weather`, `get_time` and `batch_tool`, the meta-tool from the Claude Cookbook recipe of March 5, 2025 that wraps several calls to other tools.

```python
block = response.content[0]
for invocation in block.input["invocations"]:
    result = process_tool_call(invocation["name"], invocation["arguments"])
```

**Comment 1: the first block may not be a tool call.** The model may open with a thinking block. Code that walks `response.content` should expect `thinking` and `redacted_thinking` alongside `text` and `tool_use`, so select blocks by type.

**Comment 2: only one block is handled.** A turn can contain one `tool_use` block or several. Each needs a matching `tool_result`, and all of them go back in one user message before the conversation continues.

**Comment 3: the batch shape is assumed.** Offering `batch_tool` leaves Claude free either to use it or to call the underlying tools directly in parallel. Both put every call in one turn, so branch on the tool name.

**Comment 4: `arguments` is unparsed.** The value is a JSON string and must go through `json.loads`. The loop also overwrites `result`; collect the results and join them with newlines.

Suggested replacement, where `get_weather` and `get_time` are the functions behind the tools:

```python
import json

def process_tool_call(tool_name, tool_input):
    if tool_name == "get_weather":
        return get_weather(tool_input["location"])
    elif tool_name == "get_time":
        return get_time(tool_input["location"])
    else:
        raise ValueError(f"Unexpected tool name: {tool_name}")

def process_tool_with_maybe_batch(tool_name, tool_input):
    if tool_name == "batch_tool":
        results = []
        for invocation in tool_input["invocations"]:
            results.append(
                process_tool_call(invocation["name"], json.loads(invocation["arguments"]))
            )
        return "\n".join(results)
    else:
        return process_tool_call(tool_name, tool_input)

tool_calls = [block for block in response.content if block.type == "tool_use"]
```

Call `process_tool_with_maybe_batch(tool_call.name, tool_call.input)` once per entry in `tool_calls` to fill each `tool_result`.